The report `./out/renewal-alerts-<YYYY-MM-DD>.md`, along with a `handoff_request` for Slack delivery, comes from the tier of Anthropic's Renewal Watcher template (anthropics/claude-for-legal) that holds write access. That Write-holder is `alert-writer`, which has `Read`, `Write` and `Edit`, no connectors, and no contact with untrusted documents. The deadline work happens without MCP or web access, using only the on-disk playbook configuration and the JSON from the contract-reading worker `repo-reader`. It is done by `deadline-calculator`, whose tier, shared with the orchestrator, has `Read`, `Grep`, `Glob` and `Agent` and likewise no connectors.